**`allowed_fallback_models` in the Models API**

`allowed_fallback_models` lists the models permitted to take over a request that a given Claude model declines. The API reference documents it as `beta_model_info.allowed_fallback_models` on `beta/models`. The Models API returns it on three platforms: the Claude API, Claude Platform on AWS and Claude Models on Google Cloud (Anthropic managed). It is beta-gated, and the request needs a `server-side-fallback` beta. Sending only a `fallback-credit` beta isn't enough.